`"type": "url"` marks a remote MCP server in the `mcp_servers` array of a Claude Managed Agents agent (beta, `anthropic-beta: managed-agents-2026-04-01`). Two more fields accompany it: `name`, a label such as `"my-tools"`, and `url`, the server's address. In a raw HTTP `POST /v1/agents` body:

```json
"mcp_servers": [
  { "type": "url", "name": "my-tools", "url": "https://my-mcp-server.example.com/sse" }
]
```

No auth goes in this entry. The vault that a session attaches with `vault_ids` contains credentials for that same MCP server URL.